**Q: We're on an Enterprise plan. I assumed Claude Cowork would be available in the browser and on my phone out of the box, but I see no Cowork option. Why?**

On Team and Enterprise plans, Cowork on the web and mobile needs the **Cowork in the cloud** setting, and that setting is off by default on Enterprise plans. When it is off for you, the message box on the web and mobile hides the **Chat** and **Cowork** options that the legacy setup normally shows separately. On an Enterprise plan, this default is a good first thing to check. The requirement applies to Team plans too, so a Team member with **Cowork in the cloud** off would see the same gap.